**Drafting our Claude Enterprise rollout plan for a Google Cloud KMS key. What signals success or failure after Add, and when do we notify staff?**

After a check of up to 30 seconds, claude.ai shows one of two messages.

**Encryption key configured.** means the customer-managed encryption key (CMEK) was added, and you can click **Done**. The key protects data written from that point on. Send your notice now: adding the key turns off or changes some features for every user, and people should hear which ones changed.

**The encryption key couldn't be added.** is the failure message. Track down the cause, then retry. One thing to check is that the key carries the **Organization label** shown in the dialog box.